**Tracking a Plugin across renames**

A member of a Claude Enterprise organization can rename their own Plugin in claude.ai, so code that follows member-owned Plugins through the Plugins API should key on `id`, which survives the rename. Organization-owned Plugins behave differently: the identifier they were created with remains for as long as the Plugin exists. The field that is permanent in the organization-owned case and changeable in the member-owned case is the Plugin object's `name`.